# Worked example: a first Claude API call from Java with Maven

A developer on JDK 25 wants to send one message to Claude and print the reply. The tool is the Anthropic Java SDK, which creates requests through builders and offers synchronous and asynchronous operation. This example makes a synchronous call.

The Maven dependency comes first:

```xml
<dependency>
    <groupId>com.anthropic</groupId>
    <artifactId>anthropic-java</artifactId>
    <version>3.27.0</version>
</dependency>
```

With `ANTHROPIC_API_KEY` set, the program can be a JDK 25 compact source file, the style that the SDK's documented examples use, with a bare `void main()` and `IO.println()`:

```java
import com.anthropic.client.AnthropicClient;
import com.anthropic.client.okhttp.AnthropicOkHttpClient;
import com.anthropic.models.messages.Message;
import com.anthropic.models.messages.MessageCreateParams;
import com.anthropic.models.messages.Model;

void main() {
    AnthropicClient client = AnthropicOkHttpClient.fromEnv();

    MessageCreateParams params = MessageCreateParams.builder()
        .maxTokens(1024L)
        .addUserMessage("Hello, Claude")
        .model(Model.CLAUDE_OPUS_5_6)
        .build();

    Message message = client.messages().create(params);

    message.content().forEach(contentBlock ->
        contentBlock.text().ifPresent(textBlock -> IO.println(textBlock.text())));
}
```

The builder collects the token limit, the user's text and the model constant, and `client.messages().create(params)` sends them. The reply's `content()` holds content blocks, so the program visits each one and prints `textBlock.text()` wherever a text block is present.

A teammate on an earlier JDK would swap in `System.out.println(...)` and wrap the body in a class with `public static void main(String[] args)`.

Before running it, the developer checks the key type. When the key is a personal or service account key scoped to the organization, the workspace ID belongs in the `anthropic-workspace-id` request header, which the program above does not set.